# Start from your deployment tool: MCP tunnels in Claude Enterprise

The tool you use to deploy the MCP tunnel stack for Claude Enterprise can decide the certificate question before anything else does. The stack can be set up with Helm, Argo CD, `kubectl apply`, or Kustomize, or with Docker Compose on a Linux host.

| Tool | Does the tool itself require your own server certificate? |
| --- | --- |
| `kubectl apply` | Yes |
| Kustomize | Yes |
| Helm | No; check the other conditions |
| Argo CD | No; check the other conditions |
| Docker Compose on a Linux host | No; check the other conditions |

"Your own server certificate" means that you issue the certificate for the stack's proxy, in addition to creating the certificate authority (CA). With `kubectl apply` or Kustomize, supplying only a CA isn't sufficient.

For the remaining tools, three conditions still need an answer:

1. **Credentials and access.** You can't give the deployment a setup token or access to `api.anthropic.com`. Use your own certificates.
2. **Key location.** You must keep the CA key out of the deployment. This one calls specifically for your own server certificate, because the key is in the deployment both with a setup token and with only your own CA.
3. **Sharing.** You want one CA for several clusters. Use your own certificates.

When the tool is neither `kubectl apply` nor Kustomize and none of the three conditions holds, use a setup token.

As an example, a single Linux host running Docker Compose, which can hold a setup token, can reach `api.anthropic.com` and may contain the CA key, ends up with a setup token. The same circumstances on a cluster deployed with Kustomize lead to your own server certificate.